**Model version settings** is the expandable area of the Microsoft Foundry deployment configuration where you decide how a Claude deployment is hosted. Expanding it reveals the **Model version** dropdown menu, in which versions are labeled with a hosting option. Picking the version labeled Hosted on Azure runs inference on Azure infrastructure, and picking the one labeled Hosted on Anthropic runs it on Anthropic infrastructure.